Rhea, an IT lead at a logistics firm, keeps a spreadsheet in which fellow administrators note by hand each Claude organization setting they change. Half the rows are missing the old value.

The Claude API already records these changes. `GET /v1/compliance/activities` lists activities for the authenticated tenant, and a `ClaudeOrganizationSettingsUpdated` activity in its `data` array holds an `updates` array. Each entry names the changed setting in `type`, gives the value immediately after the change in `current_value`, and gives the value immediately before it in `previous_value`:

```json
{
  "type": "files_api_enabled",
  "current_value": true,
  "previous_value": false
}
```

Both value fields are optional and nullable, so Rhea's import script must accept absent or null values. It should also keep paging until `has_more` is `false`, because a page can hold fewer than `limit` activities while more remain.